An agency developer named Lucía is tidying her onboarding notes for new hires. One line, written by a former colleague, tells people to install an Anthropic add-on for Claude Code called `claude-opus-4-5-migration`. Before she passes the notes on, she wants to check whether that instruction still holds.

It does not. The plugins README in the anthropics/claude-code GitHub repository states that the `claude-opus-4-5-migration` plugin has been retired. The README gives no reason for the retirement and names no replacement. Lucía removes the line from her notes. For the plugins that remain, the same README says Anthropic develops them in the claude-plugins-official repository, and that the `claude-code-plugins` marketplace in anthropics/claude-code still lists them and installs them from there.